Greetings, persona lines and ways of addressing the user can leak into the conclusion a subagent returns to a main agent. They also clash with what a tool-wrapped subagent should be told, namely that its caller is another agent and that it has no direct conversation with the user. Those lines are therefore deleted, the owner's remaining prompt is left untouched, and the notice about the caller can be attached at call time from a single shared file. These instructions come from step 4 of the skill in Anthropic's single-agent-loop-kit.